A running-coach app refreshes "this week's mileage" inside its standing instructions on every turn and removes the route-finding tool on rest days. The developer also sends Claude's earlier reasoning back with each request and assumes that it still counts.

On the Claude Messages API, that reasoning travels in `thinking` blocks, and preserved thinking puts a condition on them. A block stays valid only while its prefix is unchanged, and the prefix has three parts: the `system` prompt, the `tools`, and the messages that come before the block.

The mileage refresh edits `system`, and the rest-day logic edits `tools`, so each habit fails the condition. To find and fix such edits, she opens the repository that builds the requests and runs this `claude-api` skill subcommand in Claude Code. Its test requests and replays are billed at the model's normal rates.

```text
/claude-api preserved-thinking-migration
```